**Q: I'm writing a run-to-completion job for our self-hosted Claude Managed Agents queue. It should pick up anything a crashed worker left behind, then exit when nothing remains. Which settings?**

Two options on the work poller cover this. `reclaim_older_than_ms` makes the poller re-claim items that are still leased to a worker that has died. `drain` makes it finish when the queue has no more items. In Python, with `dispatch` as your own launcher:

```python
async for work in client.beta.environments.work.poller(
    environment_id=environment_id,
    environment_key=environment_key,
    reclaim_older_than_ms=2000,
    drain=True,
    auto_stop=False,  # the launched container makes the stop call
):
    if work.data.type == "session":
        dispatch(work)
```

The Go SDK exposes the same pair as the `ReclaimOlderThanMs` and `Drain` fields of `environments.WorkPollerOptions`.